**Running code when someone presses a control in a Claude Code mod**

A Claude Code mod (a plugin with hook code) that needs an action on a press puts that action in an `onPress` callback. The control's text goes in `label`, a key that triggers it goes in `hotkey`, and `dimColor` dims it. The props `key` and `plain` are accepted too. All of these belong to the `Button` element, which a JavaScript `ui.render` hook gets from `$.ui.resolve(e)`:

```javascript
Button({ key: 'more', label: 'Add one', hotkey: 'a', onPress: async () => { /* ... */ } })
```